Marco manages the computers of a marketing team that builds artifacts in Claude Desktop. The designers ask for design systems, and the analysts want their artifacts to use Claude and connectors. Marco would like to decide each request on its own.

Claude Desktop v19.9903.0 (2026-12-10) added three separate boolean MDM keys, deployed by plist or registry:

- `artifactsDesignSystemsEnabled` allows design systems. It was beta in that release, and v19.28495.1 (2026-12-15) ended the beta with defaults unchanged.
- `artifactsClaudeEnabled` allows Claude in artifacts.
- `artifactsConnectorsEnabled` allows artifact connectors.

Marco approves design systems and Claude but holds back connectors for now. In JSON configuration, used for non-MDM users or Bootstrap, his choice looks like this:

```json
{
  "artifacts": {
    "designSystems": { "enabled": true },
    "claudeEnabled": true,
    "connectorsEnabled": false
  }
}
```